A university librarian uses Claude Code to look up records from a web service, and one lookup link carries her account email as a query parameter. The fetch is refused, though nothing in it mentions a User-Agent or a `From` header.

This is how Claude Code's privacy mod treats WebFetch. The mod keeps the signed-in account's address from going out as a client's identity. For shell tools, file writes and MCP tools, it needs two matches: the address and a word that declares who is calling. WebFetch needs only one. If the address appears in `url`, the call is refused with no second word, since the URL is what goes out. Percent-encoding the address or changing its letter case makes no difference, because the mod counts it in those forms as well.